# Decision guide: which Get Workspace request fits your platform?

Get Workspace retrieves one Workspace by ID. The final part of its URL, `/v1/organizations/workspaces/$WORKSPACE_ID`, is the same on three platforms, but the host and the authentication differ. Choose by where you reach Claude.

**You call the Claude API directly.** The host is `api.anthropic.com`, and your Anthropic API key goes in a bearer `Authorization` header.

```bash
curl https://api.anthropic.com/v1/organizations/workspaces/$WORKSPACE_ID \
    -H 'anthropic-version: 2026-10-21' \
    -H "Authorization: Bearer $ANTHROPIC_API_KEY"
```

**You use Claude Platform on AWS.** The host includes your AWS region, and curl signs the request with AWS SigV4 from your AWS credentials. A session token header and an `anthropic-workspace-id` header are sent as well.

```bash
curl https://aws-external-anthropic.$AWS_REGION.api.aws/v1/organizations/workspaces/$WORKSPACE_ID \
    -H 'anthropic-version: 2026-10-21' \
    --aws-sigv4 "aws:amz:$AWS_REGION:aws-external-anthropic" \
    --user "$AWS_ACCESS_KEY_ID:$AWS_SECRET_ACCESS_KEY" \
    -H "x-amz-security-token: $AWS_SESSION_TOKEN" \
    -H "anthropic-workspace-id: $ANTHROPIC_AWS_WORKSPACE_ID"
```

**You use Google Cloud (Anthropic managed).** The host is `claude.googleapis.com`, your project appears in the path, and the bearer token comes from the `gcloud` command-line tool.

```bash
curl https://claude.googleapis.com/v1/projects/$ANTHROPIC_GOOGLE_CLOUD_PROJECT/locations/global/claudeOrganization/invoke/v1/organizations/workspaces/$WORKSPACE_ID \
    -H 'anthropic-version: 2026-10-21' \
    -H "Authorization: Bearer $(gcloud auth application-default print-access-token)"
```

Two of the three requests use a bearer header, but with different credentials: an Anthropic API key for the direct call and a Google Cloud access token for the Anthropic-managed Google Cloud call. Only the AWS request uses SigV4 signing.

One line is identical in all three commands. The `anthropic-version` header is an optional string for Get Workspace, and each request above sets it to `2026-10-21`.